Sofia's export of organization invitations stops after the first batch, even though the reply says `"has_more": true`. She is an analyst rather than a full-time programmer, and she is unsure what to send to get the rest.

The values that she needs are already in the response. List Invites (`GET /v1/organizations/invites`, in the Claude API's beta organization API) returns `last_id`, the last ID in the `data` list, and `first_id`, the first. Passing `last_id` as the `after_id` query parameter fetches the next page; passing `first_id` as `before_id` fetches the previous one.

```bash
# LAST_ID holds last_id from the previous response
curl -G https://api.anthropic.com/v1/organizations/invites \
    -d "after_id=$LAST_ID" \
    -H 'anthropic-version: 2026-10-21' \
    -H "Authorization: Bearer $ANTHROPIC_API_KEY"
```

She repeats the call with each new `last_id` until `has_more` is `false`. Both ID fields can be null, so the script should check them before use.